Ines, a technical writer, is taking a workshop and plans to read the platform documentation afterwards. She wants the explanations she gets along the way to use the real vocabulary rather than loose paraphrases. Anthropic's "Ship Your First Managed Agent" workshop asks for exactly that. The learner is there to learn Claude Managed Agents, and the workshop's `AGENTS.md` tells the coding agent to use the platform's exact names when it explains things.

The names it lists are agents, environments, sessions, events, skills, custom tools, multiagent, threads, memory stores and session outputs.

One place Ines meets them is the summary after each part, where one of three short bullets names the Managed Agents concept used. Part 2, for example, adds multiagent, and Part 3 adds memory stores.